# Support Reply: "I Pressed Stop, Got `end_turn`, and the Report Was Empty"

Thanks for the details. Your app uses Claude Managed Agents (beta, header `managed-agents-2026-04-01`) with dynamic workflows, the feature that lets an agent write a program, a workflow, that runs many agents in the background. Each execution of that program is a workflow run. Your Stop button sends `user.interrupt`, and your code marks the job finished at the next `end_turn`.

That `end_turn` came from your own request, so it tells you nothing about completion. An interrupt stops the agent's turn and ends no run. After interrupting, ignore idles until you have sent another `user.message` or `user.define_outcome`; only an idle that follows one of those counts.

Completion needs two things, in order. Every run whose `workflow_run.created` you saw must have its `workflow_run.status_ended`. Then a `session.status_idle` with `stop_reason` `end_turn` must arrive that you did not trigger yourself.

You also asked whether session status can stand in for run status. It can't. Expect a running run to hold the session at `running`, even in moments when none of its threads is working. A paused run does not hold it there, so an idle session may still have an open run. The budget is one example: the session idles with `budget_reached`, and the work stays unfinished until the run ends.

One more trap sits at the end of a run. When the agent reads a run's result, it can start another run, so recheck your list of open runs before reporting success. If you defined an outcome, that same turn can start its evaluation. No evaluation begins while any run is open, whether the run is running or idle.